A tide-and-surf assistant on Claude Haiku 4.5 reasons, calls a forecast tool and answers. When the surfer types a follow-up, input usage is smaller than the developer expected from the history he sent.

By default, Claude Haiku 4.5 keeps only the thinking of the turn in progress. Claude Sonnet 4.5, Claude Opus 4.1, Claude Opus 4 and Claude Sonnet 4 do the same on platforms that still serve them. A tool result doesn't trigger removal, but a user message that isn't a tool result strips the earlier thinking blocks:

```text
User:      Is the swell good tomorrow?
Assistant: [thinking 1] [tool_use]
User:      [tool_result]
Assistant: [thinking 2] [text]
User:      [text]
```

After that last message, the Claude API processes the request as if both blocks were never there. Stripped thinking isn't billed. Thinking block clearing can change this default.